Organizers of a city marathon have a working volunteer-coordination agent that hands tasks to water-station and route-marshal helpers. A developer now wants a race-director agent on top, lists the volunteer coordinator beneath it, and gets a 400 validation error.

Delegation in Claude Managed Agents (beta) goes one level deep. An agent that has `multiagent` set can't be referenced in another agent's `subagents.predefined_agents` or `workflows.predefined_agents` list, and both create and update requests are rejected when it is. The volunteer coordinator has `multiagent` set because it delegates, so moving it from one list to the other changes nothing.

Flatten the structure instead. List the water-station and route-marshal agents directly under the race director, alongside any other specialists that have no `multiagent` setting, and describe in the director's system prompt which work goes to whom. These lists are part of the `multiagent_20261001` type, unavailable on Amazon Bedrock.